**Q: How recent is what Claude Mythos 5 knows? It came out in June 2026, so I assumed roughly then.**

The release date was June 9, 2026, but the knowledge of Claude Mythos 5 stops earlier, in January 2026. Two cutoffs are published for the model, and they agree: the training data cutoff is January 2026, and the reliable knowledge cutoff is January 2026 as well. The second term means the date through which a model's knowledge is most extensive and reliable. Some other Claude models reach later, such as Claude Fable 5.2 with a reliable knowledge cutoff of June 2026 and Claude Opus 5.6 with October 2026.